**When to use Resumable Messages**

Resumable Messages, a beta Claude API feature that spreads one assistant turn across several requests, fits three situations:

- A turn needs more output than one request allows.
- A turn needs more time than one request allows.
- Long responses stop in the middle of a sentence or a tool call.

In each case, the response can pause and Claude can continue from the stopping point in a later request.